# How to move a project to Claude Sonnet 5.6 with `/claude-api`

The `/claude-api` command accepts a request in ordinary language and has Claude help you build with Claude Sonnet 5.6. A cautious migration can go in four steps.

**1. Ask what would break, with no edits.**

```text
/claude-api list what breaks moving to claude-sonnet-5-6. Don't edit code.
```

**2. Run the migration.**

```text
/claude-api migrate this project to claude-sonnet-5-6
```

**3. Bring the prompts up to date.** This wording limits changes to behavior that you have confirmed.

```text
/claude-api update this project's prompts for claude-sonnet-5-6. Only fix behavior that I confirm.
```

**4. Review the result by hand.** Check two things in particular.

The first is the model ID for your platform. The string `claude-sonnet-5-6` is correct on the Claude API, Microsoft Foundry, Claude Platform on AWS, and Claude Models on Google Cloud, whether Google managed or Anthropic managed. A project that calls Amazon Bedrock (bedrock-runtime) needs `global.anthropic.claude-sonnet-5-6` instead.

The second is how the project controls thinking. Code written for an earlier Claude model may rely on extended thinking, the manual mode based on `budget_tokens`. Claude Sonnet 5.6 works differently: adaptive thinking, in which the model chooses how much to think, is always active, and the effort parameter is your control over its depth. Leaving effort unset on the Claude API gives you `medium`.

When there is no existing project to move, the same command can create one:

```text
/claude-api build a small app that uses claude-sonnet-5-6
```